Spending the entire output context on a job is something Claude can be told to do, with one caveat: it must not run out of context while significant work remains uncommitted. A prompt for a very long task can state that permission and caveat, suggest planning the work clearly, and tell Claude to proceed systematically until the task is complete. Explicit requests to track progress, advance incrementally and finish components efficiently before moving on round it out. Anthropic calls this technique encouraging complete usage of context.